A developer at a travel company has been asked to build the agent that her five-person team will work with, and it needs tools to act with and memory of its own. Claude Managed Agents is the feature to look at: with it, Claude can run an agent with its own tools and memory. Claude Academy names the Claude Managed Agents API as one of the two most common ways to configure a multiplayer agent for a human-agent team, the other being Claude Tag. To get oriented, she can start with the Claude Academy tutorial "What is Claude Managed Agents?", a four-minute introduction intended for whoever will build a team's agent.